A request like "make it faster" leaves an agentic coding tool without a named component or a measurable target. Rewriting it as "Optimize the database query to reduce response time from 2 seconds to under 500ms" supplies both, along with the starting point. Anthropic uses this pair of prompts to argue for precise technical wording over vague terms in its article on rolling out tools such as Claude Code, titled "How to scale agentic coding across your engineering organization."